One generic "auth failed" message covers every credential problem in a bike-repair booking platform's tool for checking Anthropic's signed access record, and nobody knows what to fix. The Access Transparency transparency log endpoints (beta, Compliance API) separate the causes by status:

| Status | Key problem |
| --- | --- |
| `404` | No key was sent, or it is neither a Compliance Access Key nor a Console Admin API key |
| `401` | The key is invalid, deactivated or expired |
| `403` | The key lacks the required scope, `read:compliance_activities` |

A valid key can also get `404` when it has no log to read or the requested position is unavailable, so the message for that status should list those causes too. Errors arrive in the standard Compliance API JSON error envelope on every endpoint, including those that normally return text or binary.